**Failed MCP calls that may already have changed something**

Some MCP tools alter data when they run. In a room-booking server, `book_room` books a room, while `find_available_rooms` lists rooms. When a call to a data-changing tool fails, its author should ask whether the failed attempt might still have altered data. If it might have, the next step in the error message changes: the text sent to Claude should say plainly not to repeat the call. With version 2 of the MCP Python SDK, that no-retry wording goes inside the `ToolError` the tool raises.